**Q: Can prompt caching and Resumable Messages be used together on Claude Models on Google Cloud (Google managed), or do I need to do something special?**

They can be combined, with one adjustment that depends on how you send requests. Resumable Messages is the beta feature that continues a stopped turn with a resumption token.

1. **Order the request body.** Put `messages` ahead of `resumption`, and ahead of any other top-level field whose value changes during the turn. `max_tokens` and `server_timeout_minutes` are examples of fields that a resuming request may change.
2. **Hold `max_tokens` steady.** If your code uses the Python, Go, Java, or PHP SDK, send one `max_tokens` value for the entire turn and don't arrange the fields.

The second route takes the place of the first for those four SDKs.